On a smart-greenhouse controller, only the lead agent should operate the irrigation MCP server; helpers just summarize readings. The developer wrote "helpers must not water plants" in a prompt and wants something firmer.

Claude Managed Agents (beta) limits MCP access through agent definitions: declare in each only the servers it needs. Inline agents, the unsaved ones defined when work is handed out, can't be restricted that way, because they use the lead's servers. To permit listed agents only, disable `inline_agents` under both settings and name at least one agent in each:

```json
{
  "multiagent": {
    "type": "multiagent_20261001",
    "subagents": {
      "type": "enabled",
      "inline_agents": { "type": "disabled" },
      "predefined_agents": ["agent_01J8XkN5uT3vHpLqRfWdY2"]
    },
    "workflows": {
      "type": "enabled",
      "inline_agents": { "type": "disabled" },
      "predefined_agents": ["agent_01J8XkN5uT3vHpLqRfWdY2"]
    }
  }
}
```

An empty list with inline agents off returns a 400 error. Amazon Bedrock doesn't offer this type.